**Code review: a shell wrapper that ignores the probe's exit status**

The change below prepares a preserved-thinking measurement for a harness on Claude Fable 5.2. Preserved thinking binds each `thinking` block to the system prompt, tools and messages before it, and the Python probe `drop_block_probe.py` checks whether the Claude API reports an edit to them.

```bash
python3 shared/preserved-thinking-migration/drop_block_probe.py --self-test --model claude-fable-5-2 --yes || true
echo "self-test finished, continuing"
```

**Blocking: `|| true` hides the result that matters.** When the edited replay returns with no drop, the probe prints `NOT WIRED` and exits 1. That status means the check is inactive for the request, and any numbers gathered afterwards are meaningless. The script has to stop there:

```bash
python3 shared/preserved-thinking-migration/drop_block_probe.py --self-test --model claude-fable-5-2 --yes || exit 1
```

**Blocking: the route.** The description says this job calls the API directly while production passes through a proxy. A proxy or gateway can drop the `anthropic-beta` header or the `block_binding` field, so a pass on the direct route does not cover production. Run the self-test over the production path.

**Comment: cost.** Each invocation bills three short requests at normal rates for the model: the mint of a thinking block from a one-turn conversation, the honest replay as turn two, and the replay with an edited first user message. State that cost and obtain approval before the run.

**Suggestion: exercise the error path.** Appending `--mode error` makes the edited replay return the 400 in place of a dropped block:

```bash
python3 shared/preserved-thinking-migration/drop_block_probe.py --self-test --model claude-fable-5-2 --yes --mode error
```